**Q: Will a political cartoon be printed right in my lesson if I use `k12-lesson-plan-creation`? I figured all the primary sources get copied in.**

Not all of them. Anthropic's skill gives a social studies lesson two real, high-quality sources, each cited by title, author, date and archive. Public-domain text, meaning pre-1929 works and government documents, is excerpted as a `source_card` sized to the analysis the questions require. Images, photographs, political cartoons and copyrighted text are not reproduced. Your cartoon would instead be named, with its title, citation and where to find it, in Materials and in the lesson phase that uses it. Each of the two sources gets one sentence on why it was chosen, and a closing sentence states the tension or contrast the pair creates.